`"\u0001S:<key>"` is the reference format used in the data embedded in a hillclimb `report.html`, the eval report on Claude Platform. The `<key>` part names an entry in `strtab`, a map from keys to strings, and `hc-adapt.js` resolves the reference when the report loads. The map belongs to the embed alone and never appears in `state.json`.

```ts
strtab?: { [key]: string },   // report.html embed only
```